**`user_profile.program_status_updated` and other webhook events (Anthropic Java SDK)**

`user_profile.program_status_updated` is a webhook event that the Anthropic Java SDK added in version 3.7.0 (2026-11-09), and that version also accepted it on organization webhook endpoints. More webhook events followed in the same month. Version 3.10.0 (2026-11-17) added events for external key failure and recovery, and version 3.13.0 (2026-11-23) added events for external storage failure and recovery.